Years of onboarding guides and process notes at Lucia Ferrari's consulting firm live in Guru. As the person who maintains them, she asks whether the productivity plugin in anthropics/knowledge-work-plugins expects that material to be kept somewhere else.

The plugin groups this kind of tool under its knowledge base category, written in plugin files as the placeholder `~~knowledge base`. Notion is the included server for the category. Three other options are listed in the plugin's CONNECTORS.md: Confluence, Guru and Coda. Lucia's tool is on that second list, so it is a named alternative rather than the server that comes included. The plugin describes its workflows by category, and any MCP server in the category works, which means `~~knowledge base` would refer to Guru once she connects an MCP server for it.